**Must I build a fresh TypeScript tool runner to redo a Claude reply that hit the token limit?**

No, the same runner (beta) can resend the turn. Check for `stop_reason === "max_tokens"` and raise the budget with `setMessagesParams()`. That call flags state as modified, so the truncated message isn't appended and the next iteration repeats the turn.

```typescript
const MAX_TOKEN_CEILING = 8192;

for await (const message of runner) {
  if (message.stop_reason === "max_tokens") {
    const current = runner.params.max_tokens;
    if (current >= MAX_TOKEN_CEILING) {
      break;
    }
    const doubled = Math.min(current * 2, MAX_TOKEN_CEILING);
    runner.setMessagesParams((params) => ({ ...params, max_tokens: doubled }));
  }
}
```

The `break` ends retries at your ceiling, 8192 in this example. On all other turns, leave state alone so that auto-append carries on.